A customer's AWS KMS key has to be tied to that customer at the moment its config is created through the Claude API's beta Create External Key endpoint, since a user profile can't be added or changed afterward. Once bound, the key attaches only to a Workspace that has the matching user profile.

```json
{
  "provider_config": {
    "kms_arn": "arn:aws:kms:us-east-1:111122223333:key/abcd1234-5678-90ab-cdef-000011112222",
    "type": "aws"
  },
  "user_profile_id": "uprof_01SDCCSbTxrXDpWc1phhtcfK"
}
```

The key itself is described by `kms_arn` and `"type": "aws"` inside `provider_config`, and the field that names the customer is `user_profile_id`.